Plans for expanding an existing program were among the items Anthropic shared on August 21, 2026, alongside the public beta of Claude Mythos 5 in Claude Security for security teams on Claude Enterprise plans. The program to be expanded was Anthropic's Cyber Verification Program. What the company described on that date was a set of plans for expansion, not a completed change.